**Q: The chart Claude put in its reply is just a picture, right? I can't do anything with it?**

You can interact with it. Claude's custom visuals, the diagrams and charts it generates inline on web and desktop in chat and Cowork, respond to input once they appear. You can click buttons, adjust sliders, and expand the visual to full screen. You can also keep asking follow-up questions while the visual is there. The feature is in beta, so the quality and complexity of a given visual will vary, and visuals don't render on Claude for iOS or Claude for Android.